`401 authentication_error` is one of two responses that can follow the removal of a test user from a Linked billing app (Claude Platform OAuth, beta). Removal ends the connections that the person approved, and a request that uses an ended connection's access token can get this error. The other response is `user_profile_billing_not_authorized`, which refuses new requests that bill the affected organizations. Such requests typically stop within about 10 seconds.